# Five wrong assumptions about Claude Platform user profiles

A user profile (ID prefix `uprof_`) represents one of your end customers in the Claude API. Anthropic can open an enforcement action, meaning a restriction or a ban, on a profile.

**"`unrestricted` guarantees that requests go through."** The value of `enforcement_status` says only that the profile shows no open action. A request carrying that profile's ID may still be refused on grounds the enforcement fields don't reveal. When you raise such a refusal with Anthropic, supply both the request ID and the profile ID.

**"A short page is the last page."** A list response can come back with fewer than `limit` profiles, or with none, while more remain. Only `next_page` equal to `null` marks the end.

**"A webhook will tell us about a new restriction."** None is sent when an action opens or ends. List profiles on a regular schedule and diff `enforcement_status` and `enforcement_actions` against the previous run. If you filter the list to profiles with open actions and one vanishes, it was either deleted or shows no open action.

**"We can mark a customer as banned ourselves."** Both enforcement fields belong to Anthropic, and a create or update request containing either one fails with a `400`. Record your own decision, such as a suspension, in `external_user_details.account_status`.

**"Sending `null` erases a field."** Inside `external_user_details`, `null` draws a `400`, and a stored value can be replaced but not cleared. `metadata` has its own rule: an empty string removes a key, a key sent with a value overwrites the stored one, and keys left out of the request are preserved.